**The `project_ids[]` query parameter**

`project_ids[]` filters the Claude API compliance endpoint `GET /v1/compliance/apps/chats` by project. It requires `user_ids[]`, the filter on chat creators, and is not supported for org-wide queries. Project IDs are enumerated with `GET /v1/compliance/apps/projects`. A project whose `is_coordinated` is true holds no chats, so including its ID adds none to the results.

```http
GET /v1/compliance/apps/chats?user_ids[]={user_id}&project_ids[]={project_id}
```